**The `agent` field on a Claude Managed Agents session**

`agent` is a required field in the CreateSession request body of Claude Managed Agents (beta, header `managed-agents-2026-04-01`). It names the agent that the session runs and accepts three forms. A plain string ID is shorthand for the agent's latest version. An object of type `agent` carries an `id` and a `version`. An object of type `agent_with_overrides` carries an `id`, an optional `version`, and overrides that are local to the session.

```json
{ "agent": "agent_abc123" }
{ "agent": { "type": "agent", "id": "agent_abc123", "version": 4 } }
{ "agent": { "type": "agent_with_overrides", "id": "agent_abc123", "system": "Review code tersely." } }
```